**Removing shared notes after making a Slack channel private**

Making a public channel private doesn't pull back what Claude already saved from it for the whole workspace. Those entries remain readable across the workspace until an Owner deletes them from the workspace's memory files. The notes specific to the channel need no action, since they follow the channel through a change in either direction and Claude continues to read and extend them. To get the shared entries, called workspace notes, removed, ask an Owner to use Claude Tag admin settings (claude.ai/admin-settings/claude-tag).